**Q: I'm curious about the motivation here. What problem did Factory's founders think they were solving when they built their AI Droids?**

Eno Reyes, CTO and Co-Founder of Factory, described it in Anthropic's case study on the company as a problem of growth. "As software is built and companies grow, organizational structure and engineering practices become inconsistent. It leads to bottlenecks and slowdowns," he said. In his view, existing tooling fell short: "There really wasn't any one tool or system that could handle the ambiguity required to navigate the entire software lifecycle, especially one that scaled with the organization." Factory's answer was Droids, autonomous AI systems powered by Claude that automate labor-intensive tasks across the software development lifecycle.